# Design Note: Insufficient-Scope Responses for an HTTP MCP Server

**Context.** A Model Context Protocol (MCP) server that implements the 2026-07-28 authorization specification will receive runtime requests whose access token is missing a scope. This note records how such a server should reply and why.

**Response shape.** The recommended (SHOULD) reply is `HTTP 403 Forbidden`, per RFC 6750 Section 3.1, together with a `WWW-Authenticate` header in the `Bearer` scheme.

| Parameter | Content |
| - | - |
| `error` | The value `insufficient_scope` |
| `scope` | The minimum scopes for the operation, such as `"required_scope1 required_scope2"` |
| `resource_metadata` | The URI of the Protected Resource Metadata document, matching 401 responses |
| `error_description` | Optional text for human readers |

**Static or dynamic scopes.** The scopes an operation needs do not have to be fixed in advance. A server may work them out from the specific arguments and context of the request. Once they are known, they should be sent together.

**One challenge per operation.** Incremental challenges, where one missing scope is returned and another follows on the retry, were rejected. They force the client through multiple authorization round-trips for one operation and make the experience worse for the user. Whatever inclusion strategy is chosen, the server SHOULD list all scopes the current operation requires in a single challenge.

**Consistency.** The strategy SHOULD be applied uniformly, which gives clients predictable behavior.

**Effect on users.** When deciding which scopes go into a response, the server SHOULD consider user experience, because misconfigured scopes may require frequent user interaction.

**Status code boundary.** A 403 covers invalid scopes or insufficient permissions. A token that is invalid or expired MUST get 401 instead.